Claude usernames and profiles, in beta on Ultra plans, can be changed by Anthropic. It may change, remove, or reassign a username, change or remove parts of a profile, or turn a profile off, including when the rules aren't followed. If Anthropic changes your username, links to the old one stop working and don't forward, so use your new profile link. If Anthropic removes your username, the profile becomes private and its name, bio, links, and collections are removed. Any photo you added stays on your account.